**What goes in the URL when fetching an organization webhook, and is there a length limit?**

*I'm writing input validation for a wrapper around the Claude API and want to reject bad IDs early.*

The Get Organization Webhook Endpoint operation takes a single path parameter, `webhook_endpoint_id`. It is a string holding the ID of the webhook endpoint, and its maximum length is 2048. It fills the final segment of the route `GET /v1/organizations/webhooks/{webhook_endpoint_id}`.

Your wrapper can check that the value is a string no longer than 2048 before sending. It also needs to attach `anthropic-beta: webhooks-2026-10-07`, because organization webhook endpoints are in beta and requests without that header return `404`, as do requests from organizations that Anthropic hasn't enabled yet.